**Q: Our monorepo has different review rules for different folders. Can Claude Code's `/code-review` pick those up, or do we have to paste them in each time?**

You can keep them in REVIEW.md files in the folders. Claude Code 2.1.334 (December 1, 2026) added folder-level REVIEW.md support to `/code-review`: local reviews also follow REVIEW.md files found in folders above a committed change. For example, if a committed change touches `services/billing/invoice.py`, a REVIEW.md in `services/billing/` or in `services/` sits in a folder above that change, so a local review follows it. Two conditions were part of the release note: it described local reviews, and it described committed changes. Run `claude --version` to confirm that you have 2.1.334 or later.